# Handoff note: picking up a half-finished Claude cost search

You are inheriting an eval-driven search for the cheapest Claude model tier and effort level that clears our quality floor. The situation below is an illustration, with Upper and Lower as new-generation tiers.

**Layout.** Upper is the highest tier we judged cost-plausible, so the walk entered at Upper/low. Two cells lie off the grid. The old model at low effort was our round-0 diagnostic, below it. The frontier tier at low effort is the extension above it, used only after a fail.

**So far.** Upper/low failed, so we stepped right. Upper/medium passed and is recorded as the incumbent, with its cost as c*. A pass sends the walk down a tier and a fail sends it to higher effort on the same tier. Now that c* exists, both moves are limited to cells projected below it.

**Open item 1: overlap probes.** Upper went fail-then-pass, so Lower's cells that project under c* can still be run. This tests whether the smaller model working hard beats the smarter model barely trying, and it is the only point where the walk branches.

**Open item 2: the extension trigger.** This is the only upward move. Its first condition is met, since the top row's low cell failed. Check the second: whether Upper's passing cells price near the frontier tier. If they do, probe frontier/low before stopping, and project its cost from a token profile measured at low effort. If our cost-plausibility screen excluded that tier wrongly, this probe is the sole way to find out.